**`"drop_block"` has to be repeated**

`"drop_block"` is a value of `thinking.block_binding.prefix_mismatch_behavior`, a Claude API setting in beta `thinking-binding-controls-2026-08-01`. It avoids the 400 that the history-editing check returns when the beta advisor tool (one model consulting another) is removed, or its `model` or `caching` changed, with thinking blocks already in the history. The relevant part of the request body is:

```json
{"thinking": {"block_binding": {"prefix_mismatch_behavior": "drop_block"}}}
```

Sending it once is not enough. The request that makes the edit needs it, and so does each request that follows.